**Q: Our margin isn't one number. It varies by customer and job type. Can Claude for Manufacturing's onboarding handle that, and can I check it before it's saved?**

Yes to both. Step 10 of the `onboarding` skill asks for a default margin plus any customer or job type that differs, and writes the result as JSON:

```
{"default":0.32,"by_customer":{"EXAMPLE-AEROSPACE":0.28},"by_job_type":{"prototype":0.45}}
```

Your rate values are then shown back once, in their own section of the approval draft, so a typo can be caught before anything is written. Only an explicit yes saves them. They are then recorded as **confirmed**, together with the name of the person who gave them and the date.